**Building an MCP server for a Claude plugin**

An MCP server is what a Claude plugin relies on when it needs to reach the developer's product or data. Building it involves three tasks: implementing the server, setting up authentication for Claude's clients, and testing it against Claude. For testing, the developer can add the server to Claude as a custom connector. A local MCP server can also be packaged as a desktop extension.